**Sending a prompt to a Claude Code session running in the background**

Reaching a Claude Code session that was still running in the background through resume used to end in a refusal. Since version 2.1.285, released September 29, 2026, the session opened instead, and text passed along with the session's ID became its next turn. Opening such a session worked with the `/resume` slash command and with `claude --resume`, and the form that carried a prompt was:

```
claude --resume <id> "prompt"
```